# Rejected, ignored or rewritten: how Claude's OpenAI SDK compatibility layer treats a request

Anthropic's OpenAI SDK compatibility layer accepts Chat Completions requests from an official OpenAI SDK and runs them on Claude. A field that has no direct match in the Claude API meets one of three outcomes, and only the first is visible in the status code.

**Rejected.** Some inputs fail with a 400 error. Audio and file inputs are unsupported, so a message containing an `input_audio` or `file` content part is refused. In `response_format`, the structured-output field, `json_object` and `text` are refused as well; the accepted form is `json_schema` with `strict: true`. On Claude 4.7 and later models and on Claude Mythos Preview, the sampling fields belong here too: a `temperature` under 1, or a `top_p` that is not `0.99`, fails. Requests to those models should omit both.

**Ignored.** Other fields are dropped while the request succeeds. `reasoning_effort` has no effect. The `strict` parameter on a function definition has none either, which leaves the JSON in a tool call free to depart from the supplied schema. A developer who needs that schema enforced uses structured outputs in the native Claude API. Most remaining unsupported fields are handled the same way, with no error, so a successful reply is no evidence that each setting applied.

**Rewritten.** Messages with the `system` or `developer` role are lifted out of the conversation, whatever their position, and joined into Claude's top-level `system` field. An instruction placed after the fifth user turn therefore does not stay there. Mid-conversation system messages in the native Claude API are the feature for adding system instructions partway through.

The word `strict` appears in two of these groups: `response_format` requires it, and function calling disregards it.